A freelance developer installed her own Claude Code plugin to try out the mod inside it. She has since changed a button label three times and restarted Claude Code after each edit, yet the old label keeps appearing. Her stopgap is reinstalling the plugin after every change.

The edits go unseen because of which files are running. If a plugin was copied at install, Claude Code runs that copy rather than the folder she is editing. While developing, she should point Claude Code straight at her working copy with the `--plugin-dir` flag:

```bash
claude --plugin-dir ./first-mod
```

An interactive session started this way hot-reloads the plugin directory. It also reports problems such as a code error or a skipped hook as a dim line in the transcript, so she sees failures as she works.